A Python developer is building a cleanup screen for a sheet-music library. It should show details about a stored score and then offer to remove it. Searching the Claude SDK for a method called "get file" turns up nothing under that name.

The Claude Files API operation is GetFile, but its SDK method is `retrieve_metadata`, a name that reflects what comes back: the file's metadata, not its contents. At the HTTP level, both steps of the cleanup screen use one path:

```http
GET    /v1/files/{file_id}
DELETE /v1/files/{file_id}
```

The first line is GetFile and the second is DeleteFile, which removes the file. Fetching the score itself is a different operation, DownloadFile, at `GET /v1/files/{file_id}/content`. Since the Files API is out of beta, none of these calls needs a beta header.